Viktor runs Claude Code on Opus 5 through the Anthropic API. He picked `xhigh` effort for a thorny parser rewrite, then turned thinking off with `Alt+T` to skip the reasoning Claude emits before each response. He asks a colleague whether he still gets `xhigh`.

He doesn't. Some models, Opus 5 among them, don't accept an effort level above `high` together with thinking turned off. When thinking is off on the Anthropic API and Claude Code knows the model rejects that combination, it sends effort `high` in place of the higher level. Viktor's requests therefore go out at `high`.

Effort level trades token spend against capability, and `xhigh` stands for deeper reasoning at higher spend. To get it on Opus 5, Viktor presses `Alt+T` again (`Option+T` on macOS) so that thinking is back on for the session.